Organizations that keep their enterprise data catalog in Informatica Intelligent Data Management Cloud can explore that catalog from Claude through a marketplace plugin. The capability is called governed catalog discovery for Informatica Intelligent Data Management Cloud (CDGC): locating catalog assets together with their ownership, certification, sensitivity and policy information. The plugin that provides it appears in the Claude marketplace under the name Informatica.